**Q: I tried inviting a contractor who uses another company's email address, and the Claude API rejected the domain. There seem to be two domain errors. What's the difference?**

The Create Invite endpoint (`POST /v1/organizations/invites`) has two separate domain errors, both with HTTP status 400 and both reported in `error.details.error_code`.

`cannot_invite_emails_with_unverified_domains` means that the email's domain is not one of the verified domains of your organization's parent organization.

`email_domain_not_allowed` means that your organization restricts invites to an allowed list of email domains, and the list either does not include the email's domain or is empty. An empty list under that restriction therefore triggers the error for any address.

The first code points to the parent organization's verified domains, and the second points to your own organization's allowed list.